The prompt caching effect of `budget_tokens`, the budget for Claude Platform's deprecated extended thinking, was measured across three requests in one Claude Sonnet 4.6 conversation. The cache breakpoint sat in the first message. Request 1 used a budget of 4,000, wrote 1,370 tokens to the cache, and read none. Request 2 kept the budget at 4,000, wrote nothing, and read 1,370 tokens. Request 3 raised the budget to 8,000, read nothing, and wrote 1,370 tokens a second time.